`programs.cyber.tiers` in a Claude API user profile is reported in full or not at all. When a response reports the Cyber Verification Program tiers, as retrieving the profile normally does, each tier (`a`, `b`, `c`) has a key whether or not it applies to the profile. When a response does not report them, as in the list of user profiles, the map is `{}`. That empty map does not mean the tiers are inactive. The `programs` field is absent under `user-profiles-2026-09-04` and earlier beta headers.